Given limited time to make a Claude app's prompt cheaper, cutting words is the second job. Longer text that triggers nothing costs almost nothing once cached, whereas an instruction that causes a lookup to be repeated, a decision to be reconsidered or a needless tool to be called adds real per-case cost. So read the prompt first for lines with those effects. That first step is an audit for instructions that trigger redundant actions.